`skill_name_taken` is a `409` error returned by `POST /v1/organizations/plugins` in the Claude Enterprise Plugins API. It applies when the plugin is going into the library marketplace, the default destination for a new plugin, and one of its skills has the same name as an organization skill. Either rename the skill in the plugin or remove the organization skill in claude.ai.